Volunteers at a community radio station want short spoken introductions drafted for each show. The one programmer among them knows Python and the `openai` package, and wants to see what Claude writes before learning anything new.

Anthropic's OpenAI SDK compatibility layer, intended primarily for testing Claude models, accepts calls from that package. The client takes a Developer API key from the Claude Console and the Claude API address:

```python
import os

from openai import OpenAI

client = OpenAI(
    api_key=os.environ.get("ANTHROPIC_API_KEY"),
    base_url="https://api.anthropic.com/v1/",
)

response = client.chat.completions.create(
    model="claude-opus-5-6",
    messages=[
        {"role": "system", "content": "You write short radio introductions."},
        {"role": "user", "content": "Introduce the Sunday jazz hour."},
    ],
)

print(response.choices[0].message.content)
```

The `system` message sets the role, the `user` message carries the request, and the draft from `claude-opus-5-6` is read from `response.choices[0].message.content`. A personal or service account key scoped to the organization also needs the `anthropic-workspace-id` header on every request.